**We had maybe a few hundred webhook failures during a traffic spike, mixed in with successes. Are we close to some error quota that shuts off our Claude Managed Agents endpoint?**

No such quota is counted. The reason `auto-disabled after sustained delivery failures` is triggered by duration: how long the endpoint has been failing with no interruption. The number of failed deliveries is not the trigger.

Since your successes were interleaved with the failures, each `2xx` reset the window. For the same reason, one event that fails on and off cannot get a Managed Agents (beta) endpoint disabled. The case to worry about is an endpoint where every delivery fails over a sustained period. The two immediate triggers, a `3xx` response and a URL resolving to a non-public IP address, are separate.